A substitute covering a history class tomorrow has been handed a plan and wants to know where to find each thing quickly. If it came from the `k12-lesson-plan-creation` skill for Claude for Teachers, the social studies guidance calls for seven sections, arranged in teaching order:

1. At a glance
2. Compelling & supporting questions
3. Lesson goals & background for the teacher
4. Source set (2 sources)
5. Lesson sequence
6. Exit ticket
7. If you adapt this lesson

Grade band, time, materials and the standard sit in the first. Vocabulary and anticipated challenges are in the third. The background content that the teacher actually says aloud is in the fifth, inside the phase that delivers it. Claude is also told to keep overall and per-section timing realistic and not to overload the lesson.